A truncated summary is not delivered in part: the Claude API returns no `compaction` block at all when on-demand compaction (beta `compact-2026-09-04`) runs out of output room. Avoiding that means allowing at least 16,000 tokens. Streamed compaction requests at the higher effort levels have larger recommendations, 64,000 when effort is `xhigh` and the model's full output limit when effort is `max`. The parameter that takes these numbers is `max_tokens` on the compaction request.